To cut down on permission prompts when a slash command runs, a Claude Code plugin author can pre-approve tools for that particular command. The legacy example command in example-plugin, published in the anthropics/claude-plugins-official repository, does so for Read, Glob, Grep and Bash. The approval is declared in the settings block at the start of the command file, known as frontmatter, through the `allowed-tools` field:

```yaml
allowed-tools: [Read, Glob, Grep, Bash]
```